A marketplace engineer named Tomasz has a working catalog, but his store does not serve one particular seller's goods. He does not want his shopping assistant to report that the whole system is down when only that seller is out of scope.

The anthropics/commerce-agents packages separate these cases through `domain_error`, the executor method that maps a backend exception so it does not reach the model as the generic `unavailable_text`. `ShoppingToolExecutor` maps `NotOffered`, defined in `shopping_agent/backend.py`, which is meant for one item or seller the store does not serve while the system itself is on. On the merchant side, `MerchantToolExecutor` maps `ChangeNotApplicable` from `merchant_agent/changes.py`.

If Tomasz needs exceptions of his own, a port or an executor subclass maps them in `domain_error`. He then passes that class as `executor_class=` to the agent, the SDK toolset, or `build_server`.